Where should a new safeguarded deployment live when the existing setup already handles patient data? An architect at a physical-therapy network asks this about an internal IT helpdesk bot. The company has a Business Associate Agreement (BAA) with Anthropic and Legacy Zero Data Retention (ZDR).

On Claude Platform, such a company runs Enterprise Frontier Safeguards (EFS, in beta) in a new organization. The architect should contact the Anthropic account team about that new organization before accepting the terms.

Workloads with protected health information (PHI) go elsewhere, depending on the BAA:

- If BAA coverage relies on Legacy ZDR, they run in the Legacy ZDR workspace, in an organization without the no-PHI record (Anthropic's record that an organization doesn't process PHI).
- If it doesn't, they run in a separate organization with HIPAA readiness turned on.

The HIPAA Implementation Guide at https://trust.anthropic.com/resources helps check what the BAA covers.